A mobile developer named Tomás has two jobs before lunch. One is a single error message he wants in another language right away. The other is a set of source files that must be translated for every language his project supports.

Both can go through the General Translation connector, which links Claude to projects on General Translation, an AI localization platform for software teams. For the error message, Claude can translate text on the spot. For the larger batch, Claude can upload the source files and queue translations into the project's locales, meaning its target languages and regions. Because that work is queued, Tomás can later ask Claude to check translation progress. Once the files are translated, Claude can download them or review them with him.